**Worked example: forcing `get_weather` on Claude Opus 5 with the Python SDK**

A weather widget needs a tool call for every question, with no direct answer from the model. The Claude Messages API handles this through `tool_choice`. Setting its type to `tool` and supplying a `name` makes Claude call that specific tool:

```python
client = anthropic.Anthropic()

tools = [
    {
        "name": "get_weather",
        "description": "Get the current weather in a given location",
        "input_schema": {
            "type": "object",
            "properties": {
                "location": {
                    "type": "string",
                    "description": "The city and state, e.g. San Francisco, CA",
                }
            },
            "required": ["location"],
        },
    }
]

response = client.messages.create(
    model="claude-opus-5",
    max_tokens=1024,
    tools=tools,
    tool_choice={"type": "tool", "name": "get_weather"},
    messages=[{"role": "user", "content": "What's the weather like in San Francisco?"}],
)

print(response)
```

The response from Claude Opus 5 begins with a `tool_use` block, which is the block that carries the tool call. No explanation comes before it, and asking for one in the prompt does not change that. Anthropic's testing suggests that performance does not drop as a result. Thinking is skipped too, so the widget's parser will find no `thinking` block.

The request can run with adaptive thinking. Adding manual extended thinking, written `thinking: {type: "enabled"}`, makes it return an error.

Suppose the widget also needs arguments that always match the schema. The combination that guarantees both a call and conforming inputs is the `any` type, under which Claude must call one of the supplied tools, together with strict tool use. Strict tool use is enabled by putting `strict: true` on the tool definitions, which is `"strict": True` in a Python dictionary. The choice then becomes `tool_choice={"type": "any"}`.